**`create_outcome_unknown` in the Claude Tag API**

`create_outcome_unknown` is the error code that the Claude Tag API returns, with status `503`, when it couldn't confirm that it added a credential to a Bundle. The API is in beta and limited to Claude Enterprise organizations. Its message reads:

```text
the credential may or may not have been stored; send the request again, which adds no duplicate
```

The credential might already be in the Bundle, or it might be missing. Resend the same request, since repeating it doesn't create a second copy.